After searching the environment's config for settings, a developer of a fitness-coaching app finds no way to tune how the agent's saved workout notes are copied back and forth. In Claude Managed Agents (beta), a self-hosted environment's whole config is `{"type": "self_hosted"}`. Syncing of memory stores (files Anthropic keeps and copies into the sandbox for a session) is configured on the worker, through two `EnvironmentWorker` options.

The first, the sync interval, sets how often local and remote files are reconciled. The second, delete propagation, decides whether locally removed files are deleted from the store.

| SDK | Where to set them | Names |
|---|---|---|
| Python | constructor or `client.beta.environments.work.worker()` factory | `memory_sync_interval`, `memory_sync_deletions` |
| TypeScript | options object | `memorySyncIntervalMs`, `memorySyncDeletions` |
| Go | `environments.EnvironmentWorkerOptions` | `MemorySyncInterval`, `MemorySyncDeletions` |

Left unset, the interval is 15 s and delete propagation is `"enabled"`.